**Preparing a quarterly review deck with Claude**

Someone who needs slides for a quarterly review can fill the subject into this prompt: "Create a professional presentation on [topic]. Include thoughtful design elements, visual hierarchy, and engaging animations where appropriate." Claude 4.6 and later models, as Claude's latest models, usually return something usable on the first try, with strong instruction following. They handle animations and visual documents too. Together with presentations, these outputs make up the capability called document creation.